Open-ended survey answers pile up every week at a market research firm, which codes them in a bulk asynchronous job against one long codebook. The job runs for about half an hour, and the developer sees much less reuse of the codebook than hoped.

The job goes through the Message Batches API with prompt caching, the feature that lets the API resume from a repeated prompt prefix. The default cache lifetime is 5 minutes, refreshed each time the cached content is used. Batch requests commonly take between 5 minutes and 1 hour to complete, so the 1-hour cache is typically the better choice and can improve cache hits.

The longer lifetime costs more to write: 1-hour writes are 2x base input tokens, while 5-minute writes cost 25 percent more than base. The price of a cache read differs by model. Batch hits stay best-effort.